# Before, during and after: running the EFS setup file for Amazon S3

A setup file creates the AWS side of customer-owned storage for Enterprise Frontier Safeguards (EFS), a beta feature of Claude Platform. The work falls into three stages.

## Before

Open the **Connect storage** dialog in the Claude Console, fill in the bucket's details, and go no further than **Create in AWS**. Copy the file and its commands now, since they disappear from the Console once its **Test setup** check passes.

Put the file in an empty folder. With Terraform this matters because every `.tf` file in the folder gets loaded. Then verify that you are in the bucket's AWS account:

```bash
aws sts get-caller-identity
```

## During

With **CloudFormation**, run the dialog's deploy command as it appears, in the same terminal. Your values are in it, along with the 20-character `RoleDigest`. Leave the stack name, `anthropic-storage-<RoleDigest>`, alone, because the template rejects every other name.

With **Terraform**, you need version 1.5 or later and AWS provider 5 or 6. Make no edits to the file, run the dialog's prefilled commands from its folder, and read the plan before typing `yes`. Stop if the first plan would destroy anything.

## After

Look for the success message. CloudFormation prints `Successfully created/updated stack` and the stack's name. Terraform closes with `Apply complete!` and lists outputs, among them the bucket's name, its region and the KMS key's ARN.

If someone else ran the file for you, they needed both the file and the commands, and you click **Test setup** only after they've finished.